**Is there a faster way to get auto mode in Claude Code to understand my project? We run through Bedrock, so I assume the nice setup tools skip us.**

There is, and Bedrock users were included. Claude Code 2.1.304, released October 19, 2026, added the `/auto-mode-setup` command. It is a guided setup: it reads your project and your recent sessions and uses them to teach auto mode about your environment. That release made the command available on Bedrock, Vertex, Foundry, the Claude apps gateway and sessions with telemetry disabled as well. To use it, type this in a Claude Code session:

```
/auto-mode-setup
```

If you aren't sure which release you have, `claude --version` prints your installed version.